**Q: I once ran `/fork` inside a fresh fork in Claude Code, got the usual confirmation, and the copy was empty. Do I need to send a message first before forking again?**

Not from Claude Code v2.1.246 on. That release made `/fork` copy the full conversation from a session that itself started as a copy and hasn't recorded a new prompt since. It covered a `/fork` copy you attached to, a session reattached after `←` or `/background` moved it to the background, and one started like this:

```bash
claude --resume <id> --fork-session
```

Before v2.1.246, running `/fork` in such a session before sending a new prompt printed the normal confirmation but started the copy with an empty conversation. Backgrounding it with `←` or `/background` lost the conversation the same way.